The Meeting SDK iOS 5-Minute Preflight Runbook in the partner-built Zoom plugin for Claude has three rules for event and state handling. Meeting and session state changes should be correlated with participant identity and role. Reconnect and waiting-room transitions should be handled explicitly. Callback, promise and event handlers should be kept idempotent, meaning that running one again has no further effect, so that duplicate actions are avoided.